A real-estate listing writer runs the same batch first in a testing workspace and then in a production workspace. The developer changes the workspace setting between the two phases, keeps the token obtained at the start, and finds the second phase still tied to testing.

This follows from how Workload Identity Federation (WIF) mints Claude API tokens. WIF exchanges an identity provider's JWT for a short-lived Anthropic token, and the exchange scopes that token to the workspace that `ANTHROPIC_WORKSPACE_ID` names. The workspace is settled when the token is minted, so switching workspaces requires a new exchange.

For the production phase, the developer sets `ANTHROPIC_WORKSPACE_ID` to the production workspace's `wrkspc_...` ID and obtains a fresh token. In a raw call to `POST /v1/oauth/token`, the equivalent is a second request with the production ID in `workspace_id`.